Adding up every dropped-block report across all requests overstates how much reasoning an application lost on the Claude API. Once a history edit makes a thinking block stale on a model with preserved thinking (Claude Fable 5.1, for example), each subsequent request that carries the block fails the same check and produces another `input_transformations` entry. The number worth reporting is how many blocks were newly dropped in each conversation, which is the counting rule for preserved-thinking measurements.